A quality assurance tester is studying how an example project checks a model's answers. Some checks depend on the individual example, while others apply to every example equally, and he wants to see where each kind is written down.

The classification evaluation in Anthropic's claude-cookbooks repository, which runs on Promptfoo, splits them across two files. A test whose conditions change with each row is defined in `dataset.csv`. A test for conditions that are consistent across all test cases is defined in `promptfooconfig.yaml`, the file that orchestrates the evaluation.

`dataset.csv` also holds the data itself, and it is the same data used in the tutorial notebook `guide.ipynb`. The tester opens the CSV to see row-specific conditions and the YAML file to see shared ones. Promptfoo additionally offers a wide array of built-in tests, listed in its documentation.